Before photocopying a short fractions quiz, a substitute teacher wants to be sure the sheet holds only questions and space to answer. The student-facing template of the `k12-check-for-understanding` skill, from Anthropic's `anthropics/k12-teacher-skills` repository, is built that way. It opens with a topic heading and a Name/Date line. Each item then gets one `<div class="item">` block containing the item number, the prompt, the figure and the answer choices, and nothing else.

Multiple-choice answers sit in a list lettered A to D:

```html
<ul class="choices">
  <li><strong>A.</strong> [Choice A]</li>
  <li><strong>B.</strong> [Choice B]</li>
  <!-- C, D likewise -->
</ul>
```

For a constructed-response item, where students write their own answer, a few `<div class="response-line"></div>` elements replace that list. Answers and next steps appear only in the separate teacher file, so the handout can be distributed as it is.